**Who wrote the update, Claude or the application?**

The author tells two similarly named things apart on Claude Platform. When an application sends interim output for a slow call, as below, it is an async tools progress update:

```json
{ "type": "tool_result", "tool_use_id": "toolu_07", "status": "running", "content": "So far: 14 of 30 reports generated" }
```

When Claude writes its own note between tool calls, no result from the application is involved. That note is what the thinking topic "Progress updates between tool calls" means by the term.